**TypeScript has Zod schemas for Claude's structured outputs. What plays that role in Rust?**

Your own struct does. In the Claude Rust SDK, derive `Deserialize` from `serde` and `JsonSchema` from the `schemars` crate, then name the type when you call `parse()`:

```rust
use anthropic::{
    Client,
    types::messages::{MessageCreateParams, MessageParam, Model},
};
use schemars::JsonSchema;
use serde::Deserialize;

#[derive(Debug, Deserialize, JsonSchema)]
struct ContactInfo {
    name: String,
    email: String,
}

#[tokio::main]
async fn main() -> anthropic::Result<()> {
    let client = Client::from_env()?;
    let question = MessageParam::user("Extract: Li Wei, li@example.com");
    let params = MessageCreateParams::builder()
        .model(Model::ClaudeOpus5_6)
        .max_tokens(1024)
        .messages([question])
        .build();
    let response = client.messages().parse::<ContactInfo>(params).await?;
    println!("{:?}", response.parsed_output?);
    Ok(())
}
```

The params carry no schema, because the SDK transforms the schema of `ContactInfo` and sends it as `output_config.format` for you. The `?` operator appears twice at the end: once on the awaited call, and once to unwrap `response.parsed_output`, which holds the deserialized value.